The login-page route lets an app waiting on Sign in with Claude (beta) open the developer's own login page, which must act as the app's OAuth server as RFC 8252 describes. The app supplies its own `state` and code challenge, checks `state` on return, and redeems the code with its verifier. The page hands back only a single-use code, and only by redirecting to a registered URI that the app receives on the device. Matching is exact, apart from a local URI's port. An HTTPS URI that opens in a browser must have its server discard the code and redirect to an error page.